**Q: Three of my eval cases look unfair and I'm nearly out of budget. Is it fine for the agent tuning my Claude app to drop them and squeeze in one more round on its own?**

No. Hill-climbing a Claude-powered app (repeatedly changing it and re-scoring against a fixed eval) has two rules that apply in every round. One says that neither the eval set nor the budget changes until the user has been consulted, so dropping cases and exceeding the budget both have to come back to you as questions. The other says that transcripts are read from the train split only, never from the held-out test cases. Neither rule has an exception for a late round or a promising change.